Model calls and MCP server connections keep working even when a sandbox pod has no internet access. In a Kubernetes install of self-hosted Claude Managed Agents, they originate from your server and not from the sandbox. The consequence is that they remain channels an agent can use to send data, including under `closed`, the narrowest setting. Only traffic that the sandbox itself produces is restricted by `egress.mode` in `cma-values.yaml`.